A Claude Code session routed to Microsoft Foundry through an LLM gateway shows no auth skipped row unless you set `CLAUDE_CODE_SKIP_FOUNDRY_AUTH`, so the row's absence is expected without that variable. Other cloud provider routes report their base URL and skipped authentication under the provider's own name: `Vertex base URL` and `GCP auth skipped` identify Google Cloud's Agent Platform. Traffic that additionally passes through a corporate proxy adds that proxy's URL in a `Proxy` row. All of these rows are found on the **Status** tab, opened with `/status`.